An agent skill's standard entrypoint, and a navigation convention for larger skill docs as well, is the file `SKILL.md`. A preflight runbook has a different standing: it is recommended as an operational convention, but a skill is not required to include one. That distinction is drawn by the Cobrowse runbook (`RUNBOOK.md`) of the partner-built Zoom plugin for Claude, in a short note titled "Skill Doc Standard Note."